Before approving an automatic AWS re-login for her team, a network engineer named Hana has two questions. Will engineers be sent to a browser sign-in when their credentials are actually fine? And will any related traffic bypass the office proxy?

Claude Code on Amazon Bedrock handles both cases for `awsAuthRefresh`, the setting that names a command to run when AWS credentials expire. Ahead of running that command, Claude Code makes an STS `GetCallerIdentity` call to confirm that the credentials really are expired. If they still work, the command is skipped and nobody is asked to sign in. The check travels through the proxy configuration set up for Claude Code, and it honors both `HTTPS_PROXY` and `NO_PROXY`. Hana can therefore expect the STS check to follow the proxy values that her engineers have in those two variables.